**Anthropic's GRC agents**

Anthropic's Governance, Risk, and Compliance (GRC) teams run agents of their own, according to Deputy CISO Jason Clinton in "Zero risk isn't the job: a CISO's guide to agentic AI." His examples include security-questionnaire responses, and reading vendor questionnaire responses and subprocessor-change notifications and flagging the ones Anthropic should object to. Clinton raises these agents in reply to what he hears most from other CISOs: that boards ask them to move fast and governance makes security seem like the bottleneck. He argues that it doesn't have to.